**Questions About Time and Order in Managed Agents Webhooks**

These answers concern the notifications that Anthropic POSTs to a registered HTTPS endpoint when a Claude Managed Agents resource changes state.

*Which timestamp says when the event happened?*
The payload's `created_at`. The `webhook-timestamp` header records something else: the time of the delivery attempt. It receives a fresh value on each attempt, so two deliveries of one event can carry different header times.

*Why does the header change between attempts?*
The SDK's `client.beta.webhooks.unwrap()` verifies the signature and rejects payloads more than about five minutes old. Because the header is re-stamped, a retry passes that freshness check.

*How many attempts are made, and how far apart?*
At most three per endpoint per event. The waits use jittered exponential backoff in the range of 5 to 120 seconds. The exception is a response that triggers auto-disable (the automatic switching-off of an endpoint), which is never retried.

*If the timestamp differs, how do I recognize a repeat?*
By the top-level `event.id`. An endpoint may see one event more than once, and all attempts share that ID, which is also the value of the `webhook-id` header. Keep the IDs you have handled and skip any that return.

*Can I assume that events arrive in the order they occurred?*
No. `session.status_idled` can reach you ahead of `session.outcome_evaluation_ended`, and for a single resource the `.deleted` event can show up before the `.archived` one. Let the fetched resource decide your state. After a `.deleted` event such as `vault.deleted`, no object is left to fetch, so treat that event itself as final.